**Must I wait until Friday to learn whether my schedule is right?**

*Just made a weekly scheduled deployment in Claude Managed Agents and I'd hate to discover a typo days from now.*

You can verify it immediately. The deployment object returned on create (beta, header `managed-agents-2026-04-01`) has `schedule.upcoming_runs_at`, a list of the next fire times, and reading it confirms the schedule parses as you intended. For `0 20 * * 5` in `America/New_York`, an entry such as `"2026-05-09T00:00:00Z"` is the UTC form of Friday 8:00 PM local. The list reflects the exact configured schedule, while execution is jittered by up to 15% of the interval between runs (floored at 5 seconds, capped at 9 minutes), so don't tie a downstream deadline to those timestamps.